# Memo to plugin authors: how your metadata looks to administrators

Administrators in a Claude Enterprise organization can list plugins through the Plugins API. The values they read describe the served version, and they do not always match what you typed.

**Display name, description, version.** Your declared `displayName`, `description`, and `version` appear as `display_name`, `description`, and `manifest_version`. Anything undeclared reads `null`. If your plugin is synchronized from Git, check its entry in `marketplace.json`, the file that lists the marketplace's plugins. That entry decides `name` and may also supply those three values, so editing `plugin.json` alone might not change what administrators see.

**Description length.** An uploaded manifest allows 500 characters. The API can instead return the full description of one of your skills, which may run longer and may differ from `.claude-plugin/plugin.json` in the downloaded files.

**Version strings.** No upload is refused because of its `version`, but some strings read as `null`.

| You declare | `manifest_version` |
| --- | --- |
| `v1.4.0` | `1.4.0` (one leading `v` or `V` is dropped) |
| `latest` | `null` (no leading digit) |
| `1.4_0` | `null` (only ASCII letters, digits, `.`, `+`, and `-` are accepted) |
| more than 64 characters | `null` |

A version whose `version` was not recorded also reads `null`, and two versions can share one label.

**Components.** The `components` list holds `{"type", "name", "description"}` entries, ordered by type (`skill`, `mcp_server`, `command`, `agent`, `hook`, `cli`) and then by name. An MCP server appears under its manifest key, a hook under the event it runs on, and a CLI under its executable's name. Those three types always have a `null` description, so a clear server key or executable name helps reviewers. The whole list is `null` when it was not recorded.